**Menus and footers filling a research agent's context**

A competitor-tracking agent reads vendors' product pages through the Claude API web fetch tool. Looking at the transcripts, its developer finds navigation links, footers and other repeated page furniture surrounding the few paragraphs that matter, all of it billed as input. He is considering writing his own scraper to strip the pages first.

The web fetch tool has a feature for this, called dynamic filtering. It keeps the boilerplate of fetched web pages out of the context, so fewer input tokens are spent on text the task never needed.

Using it is one case of a wider rule for input cost on the Claude API: the model should receive what the task requires. As with other input reductions, he should run the agent's eval afterwards and compare both cost per completed task and answer quality.